A ski-resort app writes snow reports with Claude from an asyncio service. To work with the raw HTTP response, the service makes its calls through `.with_raw_response` and parses the result afterward with this line:

```python
parsed = response.parse()
```

After an upgrade to v1.0 of the Claude Python SDK, that line no longer gives the service what it expects.

Python SDK v1.0, released on August 20, 2026, changed this step on the async client: results obtained through `.with_raw_response` needed `await response.parse()`. The corrected line is:

```python
parsed = await response.parse()
```

The change was stated for the async client, so the developer searches the asyncio code for every use of `.with_raw_response` and adds `await` wherever the result is parsed. The v1 migration guide in the `anthropic-sdk-python` repository has before-and-after snippets for this and the other v1.0 changes.